**Classifying why Claude Code skipped an MCP server**

A script that reads `stream-json` output from `claude -p` can sort skipped `--mcp-config` entries by category. Values such as `reserved_name`, `invalid_config`, `url_missing_type`, and `unknown_type` label the kind of skip, and any unfamiliar value should be handled as a generic skip. Claude Code puts this category in the `type` field of each item in `mcp_server_errors`, the array in the `system/init` event that lists entries dropped by config validation.